**Version basis and starting points of the zoom-rtms skill**

The zoom-rtms skill, the reference for Zoom Realtime Media Streams (RTMS) in the partner-built Zoom Plugin for Claude, states that it is based on Zoom RTMS SDK v1.x and official documentation as of 2026. It closes by naming two places to begin. The SDK Quickstart, at `examples/sdk-quickstart.md`, is offered as the fastest path. The Manual WebSocket guide, at `examples/manual-websocket.md`, is for users who need full control.